"Where do I put the maximum number of machines and the subnet?" A developer at a font foundry is registering the company's build servers as the place where an agent will compile typefaces, and he expects a long settings block like those in other infrastructure tools.

For a self-hosted environment in Claude Managed Agents, the block has a single field. With the Python SDK:

```python
client = anthropic.Anthropic()

environment = client.beta.environments.create(
    name="self-hosted", config={"type": "self_hosted"}
)
```

The call, in the SDK's `beta` namespace, yields an environment with an ID of the form `env_...`. The config `{"type": "self_hosted"}` is complete as written. It has no pool, capacity or networking sub-fields, because tool execution happens on infrastructure the foundry controls, and the foundry manages those matters on its own side. The remaining steps are generating an environment key in the Console and running a worker.